Browsing Google Cloud IAM roles, a developer for a boat-charter marketplace looks for one that lets a background service fetch the cases Anthropic sends for investigation. The marketplace runs on Claude Models on Google Cloud (Anthropic managed), with one workspace for listings and another for chat.

The service will use the Safety Cases API, which is in beta and part of the Compliance API; turn the Compliance API on first if it's off. The caller needs the permissions for Safety Cases, and `roles/claude.admin` includes them. Those permissions cover every workspace, listings and chat alike, so limit who gets them.

The service authenticates with Google Cloud credentials. It uses the base URL without the workspace, appends a path such as `/v1/compliance/review/cases`, and sends the `anthropic-version` header. Listing Safety Cases tests the grant: 200 means success, even with an empty list.